Reviewing a pile of contracts, keeping track of changes in regulation, and receiving legal requests from the rest of the business are specific jobs that Anthropic's legal gallery in Claude for Legal addresses. The gallery handles each with an interactive tool, such as a tracker or a dashboard, that a team can use and share within Claude. Anthropic calls these tools artifacts.